A background session in Claude Code that fails during start-up has left better clues since November 30, 2026, the date of version 2.1.333. If macOS refused a folder, the user is directed to Privacy & Security. On both macOS and Linux, the beginning of the error is written to a log, and the file to open is `daemon.log`.